Two engineers at a moving company disagree about their quote-estimating assistant. The newer one wants to see each message that passes between Claude and the truck-availability function, so that she understands the exchange. Her colleague wants the least code possible.

Claude Platform supports both routes. Writing the agentic loop by hand with `client.messages.create` exposes the whole tool-use protocol: checking `stop_reason` for `"tool_use"`, reading Claude's `tool_use` requests, replying with `tool_result` blocks, matching each `tool_use_id` to its request's `id`, and flagging failures with `is_error`. The tool runner, an SDK abstraction reached in Python through `client.beta.messages.tool_runner()` in the beta namespace, calls the API, runs the tools and appends the results on the developer's behalf.

They can do both in sequence, as Anthropic's "Build a tool-using agent" tutorial does: she writes the manual loop to learn the pieces, then the team replaces it with the tool runner.